**Q: I've been hunting for a request parameter that turns on ZDR for my Claude API calls. What am I missing?**

Zero data retention (ZDR) is an arrangement that Anthropic enables for your organization, and on the Claude API you request it by contacting the Anthropic sales team at claude.com/contact-sales. Under ZDR, prompts and responses are not stored at rest after the API response is returned, except where needed to comply with law or combat misuse.

Two limits are worth knowing before you ask. ZDR is enabled per organization, so each new organization needs it enabled separately. It also covers only eligible features: the Messages API qualifies, while the code execution tool and message threads do not.